**A teammate wants to spin up a new, unlinked AWS account for load testing Claude on Amazon Bedrock and fill the user profile ID with made-up values. If the calls go through, is that fine?**

Don't do it that way, on either count. On Amazon Bedrock and on Claude Models on Google Cloud (Google managed), send only the IDs of user profiles you created, and send them only from AWS accounts and Google Cloud projects you linked to the Anthropic organization that creates those profiles. Calls going through wouldn't settle anything, because on these two platforms a successful response doesn't confirm that the ID matches one of your user profiles. Link the test account first and use the IDs of profiles you actually created.